**If I tell Claude Desktop to get credentials from our helper script and the script fails, it'll drop back to the static key, right?**

No. In Claude Desktop on 3P, the managed-configuration key `inferenceCredentialKind` ("Credential kind" in the app) selects the credential source, and once it is set, only that source is used. There is no fallback. With the value `helper-script`, the app relies on the helper script alone and does not try a static credential instead.

The key is an enum that has been available since version 1.8555.0. Its accepted values are `static`, `helper-script`, `interactive`, `vendor-profile`, `workforce` and `external-idp`. It sits in the Connection category and also works with the Admin Console.